Technical documentation is one of the EU AI Act's requirements for life sciences AI systems classified as "high-risk," according to Anthropic's Enterprise AI Transformation Guide for Life Sciences. It must be maintained throughout the system lifecycle. The guide says its contents cover five things: design, data characteristics, testing, change logs and instructions for use.